**Questions from a new Claude Code user**

**A teammate mentioned Dispatch. Should I set it up?**
No, because Dispatch is a retired feature. While it existed, you sent a task from your phone and it started a Claude Code session in the Desktop app.

**I want Claude to work with Slack and our database. What connects them?**
MCP does. The letters stand for Model Context Protocol, an open standard that links AI tools to external data sources and services. Slack, Jira, databases, and browsers are among hundreds of integrations that reach Claude as new tools through MCP servers.

**What exactly is an MCP server, and how do I add one?**
It is a program that gives Claude tools, prompts, or resources over MCP. Run `claude mcp add`, list it in `.mcp.json`, install a plugin that includes it, or add it as a claude.ai connector.

**Will servers that I rarely use fill my context window?**
MCP Tool Search keeps idle servers from consuming much context. It holds back tool schemas, so that startup loads only the tool names and the server instructions. The full schema of a tool is fetched when Claude decides to use that tool.

**Is a mod another kind of MCP server?**
It is a kind of plugin. A mod changes how Claude Code looks and behaves, for instance by adding a pane beside the conversation, and it is made of JavaScript or TypeScript event handlers. Reach for an MCP server when Claude needs tools for an outside service, and for a mod when you want to alter Claude Code's own appearance or behavior.